Sofia maintains a large open-source library and has done the usual things about Claude Code's memory appetite: she ran `/compact` to reduce the context, then restarted. Memory use is still high. She wants to know what is actually occupying it, and scrolling through the command menu turns up nothing relevant.

The command she needs exists but is hidden from that menu, so she has to type it in full:

```
/heapdump
```

In Claude Code, `/heapdump` is the step for memory usage that stays high after compacting and restarting, and its purpose is to find what is holding the memory. It captures a JavaScript heap snapshot along with a diagnostics file and prints a summary in the conversation. Sofia should keep the resulting `.heapsnapshot` file private, because it includes names from her data, such as file names.